`managed-agents-2026-04-01` is the beta header for Claude Managed Agents, Anthropic's feature for running autonomous agents in sessions. The feature has beta status, and this header value is the identifier attached to that beta. A developer who is looking up which beta header belongs to Managed Agents needs this exact string, with the words `managed-agents` followed by the date `2026-04-01`.

```text
managed-agents-2026-04-01
```